Higher and lower effort levels in Claude Code lead Claude to handle missing information differently. The effort level is the setting for how much work Claude does on a request. When it is higher, Claude takes more actions before returning to the user, for example reading files, running tests and double-checking. When it is lower, Claude would rather ask the user for more context than spend tokens working something out alone. Lydia Hallie describes this contrast in her July 7, 2026 article on claude.com.